**Q: While going through logs for our Claude API structured outputs calls, I found a stop reason I'd never seen: `schema_enforcement_failed`. What is it telling me?**

It means the response didn't match the schema you supplied. Structured outputs have Claude produce JSON, or strict tool call input, that follows your JSON schema, but in rare cases a response falls short of it. On models later than Claude 5.5, `stop_reason: "schema_enforcement_failed"` can flag those cases.

Keep the model condition in mind if your traffic is mixed, because the signal is described only for models later than Claude 5.5. Whichever model you call, parse JSON output only when `stop_reason` is `end_turn`, and read a strict tool's input only when it's `tool_use`.